**Q: I assumed `user_system_prompt` was Claude Code's full system prompt on every request, but most of my spans lack it. Is this a bug?**

That behavior is expected, and the attribute is narrower than you assumed. On the `claude_code.llm_request` span, `user_system_prompt` holds only the system prompt text that you supply, through the `systemPrompt` SDK option or the `--system-prompt` and `--append-system-prompt` flags. Claude Code emits it once per session rather than per request.

It appears only under detailed beta tracing (`ENABLE_BETA_TRACING_DETAILED=1` and `BETA_TRACING_ENDPOINT`, for debugging only) with `OTEL_LOG_USER_PROMPTS` set, and it is outside the stable span schema. For the complete system prompt, look at `system_prompt_preview`, which holds its first 500 characters, or at the `claude_code.system_prompt` event.